# Decision guide: which Claude Science compute is open to CMEK and HIPAA organizations?

Claude Science offers three ways to use hardware of your own: a member's computer, a server or cluster connected over SSH, and one connected with remote control. Two kinds of organization face extra limits.

| | Customer-managed encryption keys (CMEK) | HIPAA organization |
| - | - | - |
| Member's computer | An Owner can allow it, unless the key covers only some workspaces | An Owner can allow a virtual machine on a Mac or Windows PC |
| SSH | An Owner can allow it, with the same exception | An Owner can allow it |
| Remote control | Not available | Not available |

**If you need a cluster,** choose SSH in either kind of organization.

**If you use CMEK,** ask two more questions. Is **Chat and Cowork unified** kept off, or does Claude Code have zero data retention? A yes to either means Claude Science has to be set up in Cowork first. When **Chat and Cowork unified** is on and the organization is not a HIPAA one, a member who can't select **Add compute** has another path: add an SSH connection in the Claude desktop app's **Code** tab, start a session on it, then ask Claude in a new chat to use that machine over SSH. Do not count on Auto-review, which CMEK organizations lack.

**If the data includes protected health information (PHI),** no option fits. Claude Science falls outside the Business Associate Agreement (BAA) and is not HIPAA eligible, even when the code runs on a member's computer or an SSH machine, so PHI must stay out of it.